# AI-Assisted Agent Generation in the plugin-dev Toolkit

The plugin-dev plugin, kept in the anthropics/claude-plugins-official GitHub repository, is a toolkit for building Claude Code plugins. One of its skills, agent-development, covers creating autonomous agents. The examples folder of that skill holds a file named `agent-creation-prompt.md`, titled "AI-Assisted Agent Generation Template". The file describes how a plugin author can have Claude draft an agent, using Claude together with the agent creation system prompt.

The template divides the work into four steps. The author first describes what the agent is needed for. The author then sends a generation prompt to Claude. In the third step Claude supplies a configuration as JSON, and in the fourth the author converts that JSON into an agent file.

The JSON of the third step is small. The template gives it three fields: `identifier`, which is the agent's name, `whenToUse`, and `systemPrompt`. These three values cover the agent's name, its description and its instructions.

An agent file also carries settings in its frontmatter, the block between `---` lines at the top of the Markdown file, and three of them do not come from the JSON. The template sets `model: inherit`. It asks for a `color` picked from six options: blue, cyan, green, yellow, magenta or red. It also allows a `tools` array, which is optional and restricts the tools available to the agent. These three lines appear in the template as follows:

```markdown
model: inherit
color: [choose: blue/cyan/green/yellow/magenta/red]
tools: ["Read", "Write", "Grep"]  # Optional: restrict tools
```